**New to this. What does MCP actually give me, and what does it cost to adopt?**

The Model Context Protocol (MCP) turns the layer between agents and services into a protocol. An agent connects to a server that exposes your system's capabilities, with auth, discovery and rich semantics standardized. As Anthropic's April 22, 2026 article on production agents puts it, one remote server reaches any compatible client, including Claude, ChatGPT, Cursor, VS Code and more, in any deployment environment. The cost, by Anthropic's account, is a little more upfront investment. In return the integration is portable and carries the semantics needed for a feature-rich agent integration.